Passengers on an overnight ferry chat with an onboard information assistant whose Python server reaches Claude Opus 5.6 over a satellite link. When the link blips, an answer about cabin upgrades stops partway and nothing further arrives.

The server uses the message thread helper (`client.beta.messages.thread(...)`, Python `anthropic` 2.2.0 or later). Message threads are a beta Messages API feature that stores the conversation briefly so that requests carry only new messages. The helper replays the conversation once on `thread_not_found`, `thread_already_continued` or `thread_continue_in_flight`, but it does not retry a dropped stream. That recovery belongs to the application.

To re-send the interrupted turn, the code calls the helper's send method with no messages:

```python
reply = thread.send()  # re-sends the interrupted turn
```

The passenger's question doesn't have to be passed in again. The same rule holds for the helper in TypeScript, C#, Go, Java, PHP and Ruby.